A wedding-speech generator has exactly $800 a month for Claude, so its owner plans to enter 800 as the organization's monthly ceiling and treat that as a guarantee. A viral post could break that plan.

Claude Platform on AWS calculates spend at list prices, and the figure can take about 2 hours to catch up with recent usage. During that gap, requests keep succeeding even if real usage has already passed the number. This applies both to a spend limit that an admin sets and to the spend cap of the organization's usage tier. Whatever is used beyond the line before requests start failing is billed.

Since neither stop is a precise ceiling, the owner can set the limit below $800, leaving room for roughly two hours of heavy traffic.